# Review: a lab's setup notes for Claude Science on Windows

A colleague submitted these onboarding notes for using Claude Science with Ubuntu in Windows Subsystem for Linux (WSL 2).

```text
1. In Ubuntu: sudo apt install openssh-server
2. In the Claude desktop app, add an SSH connection to Ubuntu.
3. SSH is safe because it only touches the Linux side.
4. For the lab server, the app picks up your SSH key from WSL.
```

**Line 1 is incomplete.** The install needs `bubblewrap` too, the service must be started, and you need the address:

```bash
sudo apt install openssh-server bubblewrap
sudo service ssh start
hostname -I
```

**Line 2 needs detail.** The SSH host is the Ubuntu username plus the address from `hostname -I`, written as `username@address`. The user then selects **Trust and connect** and enters the Ubuntu password.

**Line 3 is wrong.** Shell commands over SSH have no sandbox, and they can change Windows files as well as Ubuntu files.

**Line 4 is wrong.** On Windows, the Claude desktop app doesn't use SSH keys or config that live inside WSL. Anyone connecting to the lab server over SSH should copy the key to the `.ssh` folder in their Windows user folder.

**A suggestion for the whole document.** Lead with remote control for WSL, because code then runs in a sandbox. The user copies the command from **Add compute** under **Remote compute** at claude.ai/science and runs it in the Ubuntu terminal. The notes should add two reminders for that route: the terminal stays open for as long as the connection is needed, and the command has to be run again after a restart.